**The Asana Plugin for Claude Code: An Overview**

Asana is a work management platform for tasks, projects and goals. The Asana plugin, kept under `external_plugins/asana` in the `anthropics/claude-plugins-official` GitHub repository, links Claude Code to Asana's V2 MCP server, the server through which Claude Code reaches Asana. With that link in place, a user can create and manage tasks, search projects, update assignments and track progress without leaving the terminal.

Two versions of Asana's MCP server matter here. The plugin's README describes the older V1 beta server, at `https://mcp.asana.com/sse`, as deprecated and gives its shutdown date as Wednesday 5 August 2026. The plugin uses the V2 server, at `https://mcp.asana.com/v2/mcp`.

V2 does not support Dynamic Client Registration (DCR). The practical result is that there is no zero-config connect: every user has to bring an Asana OAuth app of their own, registered in advance, and give Claude Code that app's Client ID and Client Secret through the `--client-id` and `--client-secret` options. When auth server or DCR errors appear, supplying those pre-registered credentials is the remedy.

Setup is needed only once. The fastest route is to run this command inside Claude Code and follow the steps that it prints:

```
/asana-setup
```

A user who prefers to work by hand goes through three stages in order. The first is creating an Asana OAuth app, the second is adding the Asana V2 server to Claude Code, and the third is authenticating and verifying the connection.